Sumble, a plugin in the Claude marketplace for researching companies, provides eight tools for lists. Four concern organization lists: `ListOrganizationLists`, `GetOrganizationList`, `CreateOrganizationList` and `AddOrganizationsToList`. The other four concern contact lists: `ListContactLists`, `GetContactList`, `CreateContactList` and `AddContactsToList`. Sumble's listing says that users can build and manage account and contact lists without leaving their conversation with Claude.